Someone editing the Field monitor template in Claude Managed Agents makes two kinds of changes in the same file. Settings such as the agent's name, description, model, MCP servers, tools and metadata are YAML keys in the frontmatter at the top (`name`, `description`, `model`, `mcp_servers`, `tools`, `metadata`). The instructions, including the five numbered steps for searching, clustering and writing the digest, are ordinary Markdown in the body underneath. The file that holds both parts is `agent.md`.